Duplicate agents keep appearing in the workspace of a dog-walking marketplace. The apply step in GitHub Actions succeeds, but the push at the end is turned away because every change to the default branch must go through a pull request.

The rejected push carries `claude-lock.json`, the file where `ant apply` (CLI 1.30.0 or later) remembers which Claude API resources it created. Without it on the default branch, the following run makes the new resources again, including scheduled deployments. When the earlier run also updated a resource, the following run refuses to apply.

Two changes let the workflow push. Add a GitHub App to the bypass list of the branch's ruleset. Then set the `token` input of the workflow's `actions/checkout` step to that app's installation token.